**Q: There's a version of Claude Desktop's M365 connector where the connection is only between the device and Microsoft, correct?**

Correct. Anthropic offers a local Microsoft 365 (M365) connector for Claude Desktop, and with it the connection stays between the device and Microsoft. Anthropic recommends the local connector for the strictest residency requirements. It appears in the June 22, 2026, announcement about Claude Desktop on AWS, Google Cloud, and Microsoft Foundry, which also describes it as an M365 connector that can run entirely on the device.